**Q: How long does a Claude batch get before it times out, and where do I see the deadline?**

A Message Batch expires 24 hours after creation. The object returned by the Message Batches API (`POST /v1/messages/batches`) carries both ends of that window as RFC 3339 datetime strings. The `created_at` field records when the batch was created. The `expires_at` field gives the moment at which the batch will expire and end processing, so you can read the deadline directly instead of calculating it. Neither field is nullable. Since a batch starts processing immediately on creation and can take up to 24 hours to complete, `expires_at` is the time to plan around when scheduling downstream work.